**`vaults.credentials` methods**

`client.beta.vaults.credentials` manages credentials in Claude Managed Agents (beta), and its path shows that credentials are nested under vaults. Python and TypeScript offer seven methods: `create`, `retrieve`, `update`, `list`, `delete`, `archive` and `mcp_oauth_validate`. In Go the resource is `Vaults.Credentials`, and the last method is written `McpOauthValidate`.

```
Python / TypeScript
client.beta.vaults.credentials.create / retrieve / update / list / delete / archive / mcp_oauth_validate

Go
client.Beta.Vaults.Credentials.New / Get / Update / List / Delete / Archive / McpOauthValidate
```